# Configuration review: an Entra app registration for the local Microsoft 365 connector

The local Microsoft 365 connector in Claude Desktop on 3P signs users in through a dedicated public client app in Microsoft Entra, called the local-mode app. A colleague registered one by hand for browser sign-in and brokered macOS sign-in (sign-in through the OS identity broker), and submitted this summary:

```
Redirect URI:               http://localhost   (added under Web)
macOS broker redirect URI:  not registered
Allow public client flows:  No
Graph delegated permissions: added, admin consent not granted
```

Each line leads to a specific sign-in error.

**Line 1.** The value `http://localhost` is correct for browser sign-in, but the platform is wrong. A URI placed under *Web* causes `AADSTS50011`, the redirect mismatch. The same error appears if the URI named in the message is absent or was entered with a different value, and for brokered sign-in that URI is the platform's broker redirect URI. Add it under *Mobile and desktop applications*.

**Line 2.** Macs will report `AADSTS900971`, no reply address provided. Register `msauth.com.anthropic.claudefordesktop://auth`. After saving, look for it in the **iOS / macOS** section.

**Line 3.** With this switch at No, brokered token requests are classified as confidential, and Entra answers with `AADSTS7000218`, saying that the request body must contain client_assertion or client_secret. Change **Allow public client flows** to **Yes**.

**Line 4.** Adding permissions isn't enough. Until an administrator consents to the Microsoft Graph delegated permissions, sign-in ends in `AADSTS65001`, admin consent required.